**Changing which BigQuery datasets Claude can read in Claude Tag**

Suppose an admin wants Claude to start querying one more BigQuery dataset, or to stop reading one it currently can. The edit happens in Google Cloud: add or remove the dataset grant on the service account created for Claude. Role grants on that account are how read access is scoped. Nothing has to be updated in the Claude Tag BigQuery connector, which offers no dataset option at all.